The absence of an error is no guide to where protected health information (PHI) may go on the Claude API. A HIPAA-enabled organization might see a `400` when it uses an uncovered feature, but the call might also complete normally, and the feature is just as uncovered then. What decides whether PHI can be sent is the feature's rating as HIPAA eligible under HIPAA readiness.